The `/pre-meeting` skill of Anthropic's Claude for Financial Advisors plugin saves new portfolios to a portfolio analytics platform (for example BlackRock Advisor Center) under a name made of the household, the skill and the date. According to the skill, names there must be unique among the advisor's saved portfolios and saved households, and they are compared trimmed and case-sensitively. A second run on the same day would produce the same dated name, so the skill tells Claude to add a short distinguishing suffix and leave the first save intact.